A customs-paperwork startup wants the importers it serves covered by Anthropic's safeguards program, and its product lead is sketching what has to be true before anyone touches a setting.

Offering Enterprise Frontier Safeguards (EFS) to customers on Claude Platform starts with Anthropic approving the company to offer it. Approval has a limit: not every approved company may offer EFS for a promptable offering.

An Organization Admin then performs the setup once, doing every step in the organization that carries customers' traffic. The work is to accept the terms, check access, connect the bucket and create the workspace. Order matters because some settings can't be undone.

These steps are for Claude Platform. A company on Amazon Bedrock follows the separate procedure for offering EFS there, and one on another platform begins with the EFS availability information.